**How do I keep Claude Code working after I walk away from the terminal?**

*I've got a long job and don't want to babysit a window. Sometimes I know that in advance, and sometimes I only realize it halfway through.*

Both cases are covered by background sessions. A background session in Claude Code keeps running without a terminal attached, so you can leave it and come back.

To start a session in the background from the beginning, run this in your shell:

```
claude --bg
```

If you're already inside a session and decide to leave, send that current session to the background with a slash command:

```
/background
```

Agent view, a research preview screen opened with `claude agents`, shows which background sessions need your input.